To fold the bar on a change in a proposed diff, VS Code users of Claude Code 2.1.336 click a chevron, which took the place of the trash icon, and the gutter icon brings the bar back. To close a chat, they can press Ctrl/Cmd+W inside it. Clicking into a diff leaves its Accept and Reject icons and commands working. All three behaviors arrived in the extension with that release.